Lot descriptions for an antiques auction house are written in bulk by Claude in Microsoft Foundry. The developer added a throttle that slows down when each response reports little capacity left. It never slows down, and the run ends in `429 Too Many Requests`.

The throttle looks for `anthropic-ratelimit-output-tokens-remaining`, which Foundry does not send. None of Anthropic's nine standard rate limit headers for tokens appear in Foundry responses: the `-limit`, `-remaining` and `-reset` variants of `anthropic-ratelimit-tokens`, `anthropic-ratelimit-input-tokens` and `anthropic-ratelimit-output-tokens` are all absent.

On Foundry, the `429 Too Many Requests` status is what reports an exceeded rate limit, and rate limiting is managed through Azure's monitoring tools. Azure Monitor, for example, tracks API usage and error rates. The developer should remove the header-based throttle and handle the 429 with retries and exponential backoff.